A curriculum developer adapting Anthropic's open-source teaching skills wants to save a step. He asks why Claude can't simply check each quiz question in its head while drafting it.

The k12-check-for-understanding skill, which builds a 1–3 item formative math check, rules that out. Its two verification gates are tests applied to every item before delivery, and they run on files that already exist in `$OUTPUT_DIR`. If Claude is still composing items, the skill says it is early. It should finish the student handout and the teacher guide, read them back, and work from that text.

The skill's reason is that the author already knows which answer was meant, so a keyed item with two correct answers looks fine. To counter this, the gates read each item back as text, require writing things down, and run only after the files exist.